**Q: I heard the HR survey example on Claude's overview page uses a skill so the report matches the previous one. Is that true, and what else is there for HR?**

A: That's right. In the illustrative demo on Anthropic's Claude product overview page, labeled "Opus High," Claude uses the People readout skill "so the shape matches last wave," reads 612 responses and 384 comments, and builds five slides. A second HR task checks a job description against leveling guide v4, marks seven changes (three leveling, four fairness) and adds an interview kit. A third runs a merit analysis of 751 eligible staff against a 3.0% pool in Microsoft Excel, flags seven rows, holds four decisions, and then drafts 738 compensation letters from a template in Microsoft Word.